**Q: I assumed financial advisors spend most of their week sitting with clients. Why would Anthropic build a product around their prep work?**

The figure Anthropic cited points the other way. When it announced Claude for Financial Advisors, its suite of connectors and workflow skills for advisors, Anthropic referred to Kitces research finding that a typical advisory practice spends only a sixth of its time in client meetings. The rest goes to the work around those meetings: piecing together information across systems in order to prepare, to plan and to document what was discussed. Claude for Financial Advisors is designed to help with those research, prep and documentation tasks.